A front-end developer has inherited a clinic scheduling website with an embedded Zoom meeting, and nobody left notes on how it was built. She needs to know which style of integration she is looking at before she changes anything.

The Meeting SDK triage intake in the Zoom plugin, a partner-built Claude plugin in the anthropics/knowledge-work-plugins repository, describes two views of the Zoom Meeting SDK on the web:

- **Client View (CDN)** uses `ZoomMtg.*` and works with callbacks.
- **Component View (npm)** uses `ZoomMtgEmbedded.createClient()` and works with promises.

Those names give her something to search for in the codebase. Calls on `ZoomMtg` that use callbacks point to Client View, and a call to `ZoomMtgEmbedded.createClient()` with promises points to Component View. The difference matters because the two views have different APIs and different customization limitations.